Web search in Claude Desktop connected to Claude for Government lets Claude look up current information, but only if the organization has turned it on. By default, Claude asks before every search and displays the search it wants to run. The user either selects Allow once to run that search or turns it down.